Conversation 17 looks wonderful. After a patch to a wedding-planning assistant on Claude Opus 5.5, that one test chat keeps all its earlier reasoning, and the developer wants to merge on the strength of it. A colleague points at conversation 31, which got worse, and wants the patch gone.

Neither argument decides anything. The patch is a preserved-thinking fix, removing an edit that made the Claude API invalidate later `thinking` blocks. A keep-or-revert decision never rests on one conversation's swing; the unit is the slice, the whole set of test conversations being replayed.

They first confirm with `prefix_diff.py` that the targeted edit is gone. Once no edits remain on the request pair where the break first occurred, they re-run the replay probe over the same slice and compare the share of conversations with a break, and the first-break turn, with the previous kept state.